**Replace IP Allowlist: calls from outside the list**

The Claude API's beta Replace IP Allowlist endpoint, `POST /v1/organizations/ip_allowlist`, is itself subject to the organization's IP allowlist. While that list is enforced and holds a range, a request sent from an address outside the list returns `403`. Under those two conditions, the replace has to come from an address that the current list already covers.